**What can a hook decide before a Claude Code tool call runs?**

*New to hooks. Is it just block or let through, and where does the verdict go in the JSON?*

A `PreToolUse` hook, which runs before a tool call, has four outcomes. It sets `permissionDecision` inside a `hookSpecificOutput` object, not the top-level `decision` field that other hooks use.

- `"allow"` skips the permission prompt, with exceptions such as actions no mode auto-approves and reads from network paths.
- `"deny"` prevents the tool call.
- `"ask"` has the user confirm.
- `"defer"` ends the turn so the tool can be resumed later. It requires non-interactive mode with the `-p` flag.

```json
{
  "hookSpecificOutput": {
    "hookEventName": "PreToolUse",
    "permissionDecision": "deny"
  }
}
```